**No need to join the halves of an interrupted block**

If a Claude API response pauses partway through a text block and a second request continues it, the application doesn't have to attach the new text to the old. The second response carries that block in full, with the earlier part and the newly written part both inside it. To know whether the turn is done, read `stop_reason`: `end_turn` signals completion. Resumed turns work this way in the Resumable Messages beta.